**Q: I've always put keys in `ANTHROPIC_API_KEY`. Is that also where my LLM gateway credential goes for Claude Code?**

Only for one type of credential. Match the setting to how your gateway team described it:

- "Bearer token" or "Authorization header" means `ANTHROPIC_AUTH_TOKEN`.
- "API key" or "x-api-key" means `ANTHROPIC_API_KEY`.
- A credential that rotates or comes from a vault means `apiKeyHelper`.

When the team handed you a string without naming its type, the starting choice is `ANTHROPIC_AUTH_TOKEN`, not `ANTHROPIC_API_KEY`. Then run a verification request, a one-token request sent directly to the gateway (your organization's proxy to the model provider). Its result shows whether you need to switch variables.